Rerankers from Voyage AI by MongoDB take two inputs, a query and a list of documents, and return the documents ranked by relevance to that query. They are invoked with `rerank()`. Of the available models, `rerank-3` has the highest accuracy and is the one recommended for most applications. A developer could use it to order retrieved material before passing that material to Claude.